Dmitri's build script fills in the branch to check from an environment variable. When the variable is blank, the marketplace check fails with a 400. When it holds a seven-character commit abbreviation, he gets a report saying the marketplace is not valid.

Both outcomes follow the rules for `ref` in Validate Plugin Marketplace Repository (`POST /v1/organizations/plugin_marketplaces/validate_repository`, Plugins API, Claude Enterprise organizations only). A `ref` returns a 400 if it is an empty string, is longer than 255 characters, contains `..`, or contains a character other than ASCII letters, digits, `.`, `_`, `-`, `+` and `/`. Any other value that is not a 40-character SHA is read as a branch name. His abbreviation matched no branch, and a nonexistent branch yields a report with `valid: false`, not a 400.

Dmitri now omits `ref` when the variable is blank and passes the full SHA for commits.